**Q: Given a memory's ID, what gets me the actual text it holds? Python, Claude Managed Agents.**

Call retrieve on that memory. In Claude Managed Agents, a memory store (beta) is persistent storage that carries information from one agent session to the next, and each memory is a single entry in it. Fetching one entry with `GET /v1/memory_stores/{memory_store_id}/memories/{memory_id}` returns its full content. The Python SDK takes the memory ID as the first argument and the ID of the store as a keyword argument:

```python
retrieved = client.beta.memory_stores.memories.retrieve(
    mem.id,
    memory_store_id=store.id,
)
print(retrieved.content)
```

In this snippet, `mem` is a memory object you already have and `store` is the memory store that contains it. The text is on the `content` field of the returned object.